**Results table needs an ID, a creation value and a model name**

*First week with the Claude API. I'm using the OpenAI Python SDK to try it out, and my spreadsheet has columns for the response ID, object type, creation value and model. Should I expect blanks there?*

All four columns will have data. The OpenAI SDK compatibility layer is Anthropic's way of letting OpenAI client code talk to Claude, and it fully supports the top-level response fields `id`, `object`, `created` and `model`.

```python
# client: an OpenAI client with base_url="https://api.anthropic.com/v1/"
response = client.chat.completions.create(
    model="claude-opus-5-6",
    messages=[{"role": "user", "content": "Who are you?"}],
)

print(response.id, response.object, response.created, response.model)
```

Blanks would appear if you added columns for `service_tier` or `system_fingerprint`, because those two fields are always empty in this layer.